`MantleClient` (Amazon Bedrock) and `Foundry\Client` (Microsoft Foundry) in the Anthropic PHP SDK require a hand-written retry for refusal fallbacks. The SDK's `RefusalFallbackMiddleware` works by retrying `->beta->messages` calls, and these two clients have no `->beta` through at least SDK version 1.22.0. Application code must send a refused request to the fallback model itself.